**Q: After a Claude Desktop update, Claude stopped asking before it reads from some of our connectors. Is that a bug, and can we get the prompts back?**

That change was intended. In Claude Desktop v20.3155.1 (2026-12-24), read-only tools of known connectors began to run without asking in chats and tasks.

An administrator has two ways to keep the prompts. The first works per server: if the server's `toolPolicy` sets those tools to `ask`, Claude asks before using them. The second is the `mcpPersistentAlwaysAllowEnabled` managed key. If it's `false`, Claude also asks before it uses read-only tools of known connectors.